After three rounds of apparently correct content have failed to shift the same group of eval failures in a Claude-powered app, writing more content is not the next step. The grading criteria for those cases may be what is wrong, and in that case further additions cannot help. Hill-climbing practice therefore puts a rubric re-read ahead of round four for any failure bucket that has held out that long.